# GovTribe in the Claude Marketplace

GovTribe is an integration listed in the Claude marketplace under the description "Search government procurement & spending data." Procurement here means government purchasing, and the integration lets a user search government contracts, awards and vendors directly from Claude.

According to its listing, GovTribe brings U.S. procurement intelligence into an AI workflow. The listing names four uses: finding relevant opportunities across federal, state and local agencies, analyzing vendor competition, exploring teaming partners, and tracking agency spending patterns. These are the listing's own claims about what the integration supports.

The listing provides 24 tools. One is called Documentation, and the remaining 23 are search tools whose names all start with the prefix `Search_`. Taken together, the search tools cover federal contracts, federal grants, state and local contracts, defense programs, vendors, contacts, files, news and category codes.

Six of the tools carry names that mention neither the federal level nor the state and local level and that refer to vendors, contacts, files, news or categories. They are `Search_Vendors`, `Search_Contacts`, `Search_Government_Files`, `Search_Government_Related_News_Articles`, `Search_Naics_Categories` and `Search_Psc_Categories`. The last two search NAICS categories and PSC categories, the two sets of category codes that GovTribe's tool list includes.